**Q: I exported my `org:admin` token, yet the SDK still seems to authenticate with my everyday API key. Doesn't the token take priority?**

It doesn't. As long as `ANTHROPIC_API_KEY` is set, both the Anthropic SDK and the `ant` CLI use that key and not the token. To manage your Claude Console organization with the `org:admin` token, clear the key variable first. Assuming you signed in under a profile named `admin`:

```bash
unset ANTHROPIC_API_KEY
export ANTHROPIC_AUTH_TOKEN=$(ant auth print-credentials \
  --profile admin --access-token)
```

With the key unset and `ANTHROPIC_AUTH_TOKEN` exported, every call that the SDK or the CLI makes from that shell carries the exported token. Which CLI profile is active makes no difference in that shell.